**Textbook passage: the unfinished turn in Claude tool use**

When the Claude Messages API returns `stop_reason: "tool_use"` with a client call (run by your code) and a server call that is still waiting, Claude's turn is open. The follow-up request completes that turn and does not begin a new one, which explains its form. In Python, with `results` mapping each client call's ID to its output:

```python
messages.append({"role": "assistant", "content": response.content})
messages.append({
    "role": "user",
    "content": [
        {"type": "tool_result", "tool_use_id": call_id, "content": output}
        for call_id, output in results.items()
    ],
})
response = client.messages.create(
    model="claude-opus-5-6", max_tokens=1024, messages=messages, tools=tools
)
```

The earlier messages stay, the assistant content goes back unchanged, and each client `tool_use` block receives one `tool_result`. The waiting server call receives none. The API adds the results to the open turn, runs the server tool and continues, so a loop that does this for every `tool_use` response never has to look for waiting calls. Although one turn is being completed, the history keeps three separate messages in order: first response, `tool_result` message, next response.

A turn can stay open for several rounds. In programmatic tool calling, code in the `code_execution` tool calls your tools, and that block's result appears only when the code completes, which can take more than one set of results. The user message has the form shown above, and the request must also return the `id` from the response's `container` field, which the snippet omits.

New instructions wait for the turn to close. Continue until `stop_reason` is neither `tool_use` nor `pause_turn`, then append the input to the same `messages` list as a new user message. Requests with Resumable Messages (beta) enabled follow that feature's procedure instead.